Marta leads a platform team whose builds depend on a custom compiler toolchain and several in-house command-line tools. She wants Claude's remote coding sessions to start on a machine image her team assembles, with those tools already in place.

A self-hosted environment in Claude Code fits this. In a self-hosted environment, Claude Code cloud sessions run on a runner image that the organization builds and maintains, so Marta's team decides what goes into the image. The team also takes on its upkeep, which includes testing each new image before it reaches the production environment.

She should check her plan first. Self-hosted environments are in public beta, and they are offered on Team and Enterprise plans.